Once a Claude workspace has a customer-managed encryption key (CMEK), that key can't be replaced with another. A team that creates a second key and wants to use it therefore needs to create a new workspace for that key. Trying to attach the second key to the original workspace is refused, and the message reads "This workspace already has a different external key attached."